Hannah, a data analyst, adapted a notebook that asks Claude for search terms as JSON. Her parser fails, and the printed reply is missing its first curly brace.

That brace belongs to the prompt. The Claude Cookbook recipe "Retrieval-augmented generation using Pinecone" (February 18, 2024, Python, written for the older claude-2.1 model) ends its keyword prompt with `\n\nAssistant:{`, so claude-2.1 continues a JSON object that is already open. Inside an f-string, the literal brace is written `{{`. The code then puts the brace back on the front of the reply:

```python
def create_keyword_prompt(question):
    return f"""\n\nHuman: Given a question, generate a list of 5 very diverse search keywords that can be used to search for products on Amazon.
The question is: {question}
Output your keywords as a JSON that has one property "keywords" that is a list of strings. Only output valid JSON.\n\nAssistant:{{"""

keyword_json = "{" + get_completion(create_keyword_prompt(USER_QUESTION))
```

Here `get_completion` wraps `client.completions.create`. Hannah had dropped the `"{" +` part.